PowerShell or CMD refusing to run `claude` after an npm install of Claude Code can mean that `bin/claude.exe` is still a shell-script placeholder, never replaced by the real native binary. That happens when the platform binary wasn't downloaded or the package's postinstall step didn't run. The same underlying state looks different on macOS and Linux, where the placeholder does run and prints a message beginning with this line:

```text
Error: claude native binary not installed.
```